A technology reporter is writing about reusable instruction packages for AI assistants. Her editor asks whether Anthropic developed its published format alone, and what the company has said about anyone else picking it up.

The format is Agent Skills, which Anthropic published as an open standard so that skills, folders of instructions that teach an AI a workflow, can be portable across tools and platforms. In the "Distribution and sharing" chapter of "The Complete Guide to Building Skills for Claude," Anthropic wrote: "We've been collaborating with members of the ecosystem on the standard, and we're excited by early adoption."

The reporter can therefore write that Anthropic said it had been collaborating with members of the ecosystem on the Agent Skills standard and that it was excited by early adoption. Both statements are Anthropic's own account, so she attributes them to the company.